A roofing contractor tracks labor cost by job and by month. This week began on the 29th and ended in the next month, and she asks Claude whether she should cut the week in two so each month's costs come out right.

The payroll-prep skill in Anthropic's Small Business plugin says to leave the week intact. Its timesheet intake reference notes that period boundaries matter most at month end. A week that straddles the 31st has hours in two months for job costing, yet it produces only one paycheck. The skill's instruction is to "keep the pay period whole and let the books sync handle the split." Claude therefore prepares her run over the full week as one period, and dividing the hours between the two months is left to the books sync.